A physicist reading a draft argument sees an identity and a numerical constant that the whole proof leans on. He asks whether anything requires testing them by computer during the write-up.

The DRAFT BRIEF of the `siege` skill, part of the math-proof Claude Code plugin, instructs the judge sub-agent that writes `proof.md` after the rounds end. It tells the judge to use python3 whenever a concrete computation would confirm or kill a step. The brief names three cases: checking a candidate identity on examples, verifying a constant, and testing a claimed counterexample numerically. The physicist's identity falls under the first case and his constant under the second. The brief gives its reason in three words: "Checking beats believing."